Leaving out the artifact type is allowed in a hillclimb eval report (claude-api skill, state schema v2), since the type gets inferred from the reference string. An entry can be this short:

```json
{ "ref": "inputs/brief.pdf" }
```

To state the type explicitly, set `kind` to one of `"image"`, `"svg"`, `"html"`, `"pdf"`, `"json"`, `"text"`, `"code"`, `"file"` or `"url"`. An `alt` string can be added as well. The full shape, `{ kind?, ref, alt? }`, is the schema's `Attachment` type.